**Comparison: two ways to learn why a Safety Case closed**

A Safety Case is a request from Anthropic that asks your team to investigate a set of messages. It is part of Enterprise Frontier Safeguards, which is in beta. Anthropic writes each Safety Case as a JSON file under `review-cases/` in your Case bucket, the bucket you select under **Safety Case and Transcript storage**. Your team can answer with a response file in `review-responses/`.

The Safety Case file reports progress in `status.type`. While Anthropic has not read a valid response, the value is `open`. After reading one, Anthropic rewrites the file and the value becomes `closed`. The explanation for the close is available in two places, and they are not equally complete.

| Where you look | What it says about the close | Limitation |
| --- | --- | --- |
| Safety Case file in the Case bucket | `status.reason.type` of `responded` confirms that Anthropic received your response. | `status.reason` can be `null`, even when Anthropic has your response. |
| Safety Cases API, on Claude Platform | It always gives a reason. | No `null` gap to interpret. |

Start with the file. If it shows `closed` with `responded`, you have your confirmation. If `status.reason` is `null`, the file proves neither that the response arrived nor that it was missed, so a team on Claude Platform reads the same Safety Case through the Safety Cases API.

Uploading the response a second time does not settle the question. A closed Safety Case stays closed permanently, and Anthropic ignores any response file written after the close.